**Reviewing only the request builder misses most history edits**

A truncation routine, a compaction step, an injected reminder or context snippet, and media handling can each alter what Claude is sent from one turn to the next. So can a plugin or MCP server connecting, a sub-agent's transcript, or a switch of model. On models with preserved thinking, such as Claude Opus 5.5, replayed `thinking` blocks must match the `system`, `tools` and `messages` before them. Every path that touches those three parts within a conversation falls inside the scope of a preserved-thinking migration.